**Q: How did Anthropic test whether old prompt habits hurt newer Claude models? I want to copy the setup for my own migration.**

The support-desk prompt-audit evaluation, reported August 8, 2026, had three parts.

1. **Tasks:** 44 support tickets that Anthropic constructed, graded deterministically.
2. **Prompts:** six system prompts. Each took the same clean prompt and added one pattern common in prompts written for Claude Opus 4.8 and Claude Sonnet 4.6.
3. **Cases:** the older model, the newer model on the identical prompt, and the newer model after the audit. Each case was averaged over all six prompts and 44 tickets.

The migrations tested were Claude Opus 4.8 to Claude Opus 5 and Claude Sonnet 4.6 to Claude Sonnet 5. Adding one pattern at a time lets you attribute a change in cost or accuracy to that pattern.